**I know the REST path I want, `/v1/environments`, but not what my SDK calls its class or fields. How do I map one to the other?**

Go to the repository for your language under `github.com/anthropics/`, for example `anthropic-sdk-go` or `anthropic-sdk-ruby`. Each one holds that language's bindings, meaning the classes, methods, namespaces and fields that correspond to the API.

The Anthropic SDKs have beta support for the Claude Managed Agents endpoints `/v1/agents`, `/v1/sessions` and `/v1/environments`, plus related resources. To locate the bindings, search the repository for `BetaManagedAgents`, `beta.agents` or `beta.sessions`. Spelling varies by language, so try the equivalent namespace if a term finds nothing: Go, for instance, uses `client.Beta.Agents`, and PHP uses `$client->beta->agents`.